Amateur astronomers chat with a telescope setup helper on `claude-fable-5-2`, and its answers appear on screen as they are generated. The developer's logging was written for whole JSON responses, and since the move to streaming it can no longer find the report of discarded reasoning.

That report is the `input_transformations` array, which lists thinking blocks that the Claude API dropped or let through although invalid. It requires the beta header `thinking-binding-controls-2026-08-01` and a model that supports thinking. In a stream, the array sits inside the `message` object of the `message_start` event, so the logger can record it as the stream opens.

One exception changes where to look. After a mid-stream fallback, the array that counts is carried by the final `message_delta` event. The logger should hold the opening value and replace it with that one when a fallback has occurred.